# Worked example: what happens to an existing proposal in the MCP Filesystems Working Group

Several proposals to extend Resources in the Model Context Protocol (MCP) overlap, and the Filesystems Working Group (WG) is charged with reconciling them into one coherent design. This example traces how two such SEPs (specification proposals) are meant to be handled.

**The open proposals.** When the charter (last changed 2026-10-27) was written, two were open:

- SEP-2571, "Resource Submission for Agent Coordination", proposing `resources/create` and `resources/delete`.
- SEP-2532, "Resource Streaming for Binary Content Delivery", proposing `resources/stream`.

**Which goes first.** SEP-2571 does. The group begins by taking it up with its author, because create and delete are already covered there. In general, the ordering of proposals within the group is something the WG Leads decide autonomously, as they do meeting logistics and scheduling.

**The possible endings.** The group counts resolution of every proposal in this space among its success criteria. Each of the two should finish in one of three states: folded in, superseded, or explicitly scoped out. Leaving either one open does not satisfy the criterion.

**Who can close one.** Suppose the group's own SEP ends up superseding an in-scope proposal. The WG Leads have autonomous authority to triage and close it, on the condition that they document the rationale.

**Where to raise a question.** Someone whose server depends on the outcome of either proposal can look to the group's Discord channel, `#filesystems-wg`.